**Q: What do the basic Kubernetes objects for the Agent Proxy look like, and will they work for runners in a different cluster?**

The example deployment of Claude Code's self-hosted Agent Proxy (public beta) uses its own `agent-proxy` namespace, a ServiceAccount with `automountServiceAccountToken: false`, and a `ClusterIP` Service on port 8443:

```yaml
apiVersion: v1
kind: Namespace
metadata:
  name: agent-proxy
---
apiVersion: v1
kind: ServiceAccount
metadata:
  name: agent-proxy
  namespace: agent-proxy
automountServiceAccountToken: false
---
apiVersion: v1
kind: Service
metadata:
  name: agent-proxy
  namespace: agent-proxy
spec:
  type: ClusterIP
  publishNotReadyAddresses: true
  selector:
    app: agent-proxy
  ports:
    - port: 8443
```

This serves runners in the same cluster. Runners outside the cluster need an internal load balancer in place of the `ClusterIP` Service. The `publishNotReadyAddresses: true` line suits one replica with a `/readyz` readiness probe; omit it for several.